A lead developer at a property management company knows things about her specialist agents that are not obvious from the code. She is willing to let a coding assistant restructure them, but she fears a sweeping rewrite that she cannot review or undo piece by piece.

The single-agent-loop skill, part of Anthropic's single agent loop kit and run in Claude Code, leaves those decisions with her. It audits first, then stops and shows one of four verdicts for each subagent: fold (turn it into a skill and tools in the main agent), merge, call as a tool, or keep. She corrects any verdict it got wrong.

After that, the skill works through the plan one change at a time. Every change gets its own eval run and a comparison, and she decides whether that change stays.